Deploy with Helm is the Kubernetes path for running an MCP tunnel in production on Claude Platform, and it comes with automatic credential management. MCP tunnels connect Claude to private MCP servers and are in research preview. The other production path, Deploy with Docker Compose, is a hardened deployment on a single host that works with or without programmatic access. Both differ from the quickstart setup, which uses Docker Compose with manual credential provisioning for local testing.